Every month end, Dolores, a controller at a small manufacturer, watches her team stay late matching bank statements against the ledger and assembling reports. She wants to know whether any accounting software has measurably shortened that stretch.

One example appears in Anthropic's November 2025 article "Building AI agents for startups." Campfire, which the article calls a modern accounting software provider, used Claude to help accounting teams accelerate their monthly close process through its Ember AI chat interface. According to Anthropic, this cut 3 days off the close timeline, with 90% less time spent on bank reconciliation and 50% faster reporting. The article presents Campfire as a case of eliminating busywork: AI agents automate repetitive work and give teams their time back without adding headcount, which is the pressure Dolores feels at each close.